No beta endpoint is needed to define a strict tool for the Claude API in Java. The request is an ordinary `client.messages()` call built from `com.anthropic.models.messages` types. Two of them are the key types for the feature, which is called strict tool use: `Tool` for the tool definition, and its nested type `Tool.InputSchema` for the schema of the tool's input.